**Parsed structured output from a thread helper in C#, Java, Go, PHP and Ruby**

`client.Beta.Messages.Thread<T>(...)` creates a C# message thread helper that yields parsed structured output. Message threads are a Claude API beta (`message-threads-2026-08-12`) for conversations kept briefly on the server, and the format is set when the helper is created. Four other SDKs work as follows:

- Java: create the helper with `thread(...)` and `outputConfig(MyClass.class)`.
- Go: `Send` unmarshals into the struct that `Params.OutputConfig.Format.Schema` points to.
- PHP: `send()` sets `parsed` on the text blocks when `outputConfig` names a model class.
- Ruby: pass `output_config: {format: MyModel}` to `thread(...)`, then read `reply.parsed_output`.